**Three ways to manage history, and what each means for a task budget**

Long agent runs handle their message history in different ways, and the choice determines whether a request needs `task_budget.remaining`. Task budgets are in beta (header `task-budgets-2026-03-13`) on the Claude API, Claude Platform on AWS, Claude Models on Google Cloud and Microsoft Foundry, for supported models such as `claude-opus-5-6`. They supply an advisory token countdown for an agentic turn. `total` sets the allowance, and the optional `remaining` carries over a remainder from a prior request.

| History handling | Effect on the countdown |
| --- | --- |
| Full history resent, never compacted | The server tracks it. Omit `remaining`. |
| Server-side compaction during a turn | The budget does not reset. Tokens the turn consumed earlier still count. |
| Your code summarizes or rewrites messages | The server has no memory of earlier spend. Pass `remaining`, or the countdown resets to `total`. |

The third row takes client-side bookkeeping. With the Python SDK, subtract the usage of the removed messages from `total`:

```python
tokens_spent_so_far = 45000  # usage of messages removed from history

with client.beta.messages.stream(
    model="claude-opus-5-6",
    max_tokens=128000,
    output_config={
        "effort": "high",
        "task_budget": {
            "type": "tokens",
            "total": 128000,
            "remaining": 128000 - tokens_spent_so_far,
        },
    },
    messages=messages,  # the compacted history
    betas=["task-budgets-2026-03-13"],
) as stream:
    response = stream.get_final_message()
```

Sending `remaining` once is not enough. The value belongs on the request that compacts and on every request that follows it. In all three rows the budget is a soft hint, and `max_tokens` is the hard cap on each individual request.